# Decision guide: network access for a Claude Managed Agents sandbox

In Claude Managed Agents (beta), an environment configures the sandbox where an agent works. Four questions settle how far that sandbox and the agent's web tools can reach.

**Where should the sandbox run?** Use `type: cloud` for a cloud sandbox. If it has to run on infrastructure you operate, choose self-hosted sandboxes. The `networking` field discussed next governs outbound traffic from a cloud sandbox.

**Can you name the needed hosts ahead of time?** If so, select `limited`. It admits the hosts in `allowed_hosts`, and setting `allow_package_managers` or `allow_mcp_servers` to `true` grants further access. Only when the agent must visit sites you cannot enumerate beforehand is `unrestricted` the fit; it permits all outbound traffic apart from a general safety blocklist.

The recommended shape is an explicit list, shown with the Python SDK:

```python
environment = client.beta.environments.create(
    name="api-access",
    config={
        "type": "cloud",
        "networking": {
            "type": "limited",
            "allowed_hosts": ["api.example.com"],
            "allow_mcp_servers": True,
            "allow_package_managers": True,
        },
    },
)
```

Grant the smallest access the agent can work with, and audit the host list regularly.

**Are you creating it through the API or the Console?** An API request with no `networking` field yields `unrestricted`, so state the mode yourself. The Claude Console form opens on **Limited** with nothing else allowed.

**Do the web tools need their own limits?** Neither `unrestricted` networking nor a self-hosted environment constrains `web_search` or `web_fetch`. To narrow those tools, put `allowed_domains` or `blocked_domains` on the tool's entry in the agent toolset.